A health check at a florist delivery network turns red whenever the security sign-off query returns no rows, and it has been red since the day the connector was deployed.

The check is too strict. When the Compliance API Activity Feed on Claude Platform is filtered with `activity_types[]=org_security_control_attestation_updated`, an empty `data` array is a valid response. The feed holds only changes made since it began recording Security posture activities for the organization, and it stays empty until an attestation (a person's recorded statement about a security control) is made or changed.

To prove the connector works:

1. Confirm that the organization has Security posture activities.
2. Have someone attest to a control.
3. Wait a while, then repeat the request.

The wait matters because these activities can become queryable later than the feed's usual 1-minute indexing lag.